When the text that Claude writes is meant to serve as an API's reply, it needs the format of an API response. A typical body has a `status`, a `data` payload, an `errors` list and a `metadata` object. Those four fields can be written down as a JSON schema and sent to a supported model, for example `claude-sonnet-5-5`, together with the prompt. The Claude Platform feature that fits this job is structured outputs, which is stable.